Priya is scoping a mobile tutoring app in which students and tutors meet over video. Before she briefs the backend team, she needs to know how many kinds of credential the app will have to handle.

The Zoom plugin in Anthropic's knowledge-work-plugins GitHub repository, found under `partner-built/zoom-plugin`, is a Claude plugin for planning, building and debugging Zoom integrations. Its notes on the Zoom Meeting SDK React Native wrapper list two token types, each handed to a different call:

- `jwtToken`, passed to `initSDK`. This is a Meeting SDK JWT, used for SDK authorization.
- `zoomAccessToken`, passed to `startMeeting`. This is a ZAK token, used for host start.

Priya's brief therefore lists two tokens. The plugin's security model also says to generate tokens server-side only, so producing them belongs to her backend team and not to the mobile client.